Skills in a Claude plugin, which are the knowledge and workflows the plugin gives Claude, can do more than run once on request. A recurring skill can run as a scheduled task, and the user's criteria are applied every time it runs. Skills can also chain to each other. In a chain, the output of one skill feeds the next skill.